A weather kiosk has a small screen, and its developer wants to ask Claude for brevity right after each forecast lookup. In the Python SDK's tool runner, a beta helper that drives the tool-calling loop, `append_messages()` does this. Calling it inside the loop tells the runner that the code is managing history, so the call must include the assistant message and the tool result along with the follow-up.

```python
runner = client.beta.messages.tool_runner(
    model="claude-opus-5-6",
    max_tokens=1024,
    max_iterations=10,
    tools=[get_weather],
    messages=[{"role": "user", "content": "What's the weather in San Francisco?"}],
)

for message in runner:
    if message.stop_reason != "tool_use":
        continue

    tool_response = runner.generate_tool_call_response()
    if tool_response is not None:
        runner.append_messages(
            message,
            tool_response,
            {"role": "user", "content": "Please be concise."},
        )
```

`get_weather` is the kiosk's own tool. Turns with any other stop reason skip the append, which leaves state untouched and lets the loop exit.